**No warning beforehand, then a refusal about a comment the page "no longer shows". Did I miss a banner?**

*The attestation looked perfectly normal on the Security posture page in claude.ai until I submitted the dialog.*

You missed nothing. "This control's attestation has a comment that this page no longer shows for your organization" appears only once you click **Attest** in the dialog box. Before that click, the attestation displays no sign of the problem.

Your first step is to contact your Anthropic account team. Avoid three things in the meantime: trying the save again, asking another member to try it, and clearing the attestation. A repeated save is not always refused and can delete the hidden comment without showing it first. Clearing deletes that comment too, and the deletion cannot be undone.